**Q: My provisioning script for Claude Tag may run twice. Am I right that attaching a Bundle to a Slack channel it's already on just hands back the existing attachment?**

Yes. In Anthropic's beta Claude Tag API, the attachment between a Bundle and a Slack channel or Slack workspace is called a Bundle Target, and Attach Bundle is the endpoint that makes it:

```
POST /v1/organizations/claude_tag/bundles/{bundle_id}/targets
```

When the Bundle is already attached to the channel or workspace that the request names, the call returns the existing Bundle Target. A second run of your script gets the same attachment back. Detaching behaves differently: a repeated Detach Bundle request returns 404.